**After a paused turn, should I strip the dangling `server_tool_use` block and add a "please continue" message?**

Do neither. To continue a Claude Messages API response whose `stop_reason` is `pause_turn` (a server-tool loop reached its iteration limit), keep all earlier messages and append the response's `content` as an `assistant` message exactly as you received it. That includes any `server_tool_use` block, the record of a call to a server tool like web search, that has no result block yet. Send the new request with the same `tools` as before, and let that `assistant` message be the last one, with no user message after it. Requests that enable Resumable Messages (beta) work differently and continue with a resumption token.